**Before and after: moving a timeout setting to `anthropic` 1.0**

Consider a Python script written when Anthropic's SDK for the Claude API still used the `httpx` library. It built its timeout from that library:

```python
# before
import anthropic
import httpx

client = anthropic.Anthropic(
    timeout=httpx.Timeout(60.0, read=5.0, write=10.0, connect=2.0),
)
```

The package is still installed with `pip install anthropic` and loaded with `import anthropic`, but from version 1.0 onward its HTTP layer is `httpx2`. Objects that come from the `httpx` package are either rejected or fail when the request is made. That applies to `httpx.Timeout`, `httpx.Client`, transports and limits alike.

One repair removes the HTTP import. The SDK exposes `anthropic.Timeout`, which is the `httpx2.Timeout` class:

```python
# after, option 1
import anthropic

client = anthropic.Anthropic(
    timeout=anthropic.Timeout(60.0, read=5.0, write=10.0, connect=2.0),
)
```

A second repair suits code that does need the HTTP library. Changing the import line to an alias leaves the rest of the names as they were:

```python
# after, option 2
import anthropic
import httpx2 as httpx

client = anthropic.Anthropic(
    timeout=httpx.Timeout(60.0, read=5.0, write=10.0, connect=2.0),
)
```

If separate read, write and connect values are unnecessary, no timeout object is required at all. A float in seconds is accepted, as in `anthropic.Anthropic(timeout=20.0)`.

Timeouts are only one place where older code touches `httpx`. For the rest of an `httpx`-era codebase, two aids exist: the v1 migration guide, which is `MIGRATION.md` in the anthropics/anthropic-sdk-python repository on GitHub, and the `/claude-api upgrade python` command.